`$event->id` is the value that identifies duplicates after PHP code reconnects to a Claude Managed Agents session. The reconnect pattern stores the ID of every listed history event as a key in `$seenEventIds`. In the loop over the live `$stream`, a known ID triggers `continue`, and an unknown ID is added to the array before the event is handled.

```php
$seenEventIds = [];
foreach ($client->beta->sessions->events->list($session->id)->pagingEachItem() as $event) {
    $seenEventIds[$event->id] = true;
}

foreach ($stream as $event) {
    if (isset($seenEventIds[$event->id])) {
        continue;
    }
    $seenEventIds[$event->id] = true;
    // handle the event
}
```